**Q: I've done plenty of closes by hand. What does the first step of the close-month skill in Anthropic's small-business plugin produce, and where do I come in?**

Step 1 runs the `month-end-prep` skill from start to finish, with the target month as its input. It outputs the reconciliation table, the flagged items, the P&L narrative, and the close packet as an XLSX plus a one-page PDF. Flagged items fall into three kinds: uncategorized transactions, suspicious duplicates, and missing receipts.

Your part is the sign-off. `month-end-prep` has its own sign-off at its Step 6, and that gate still holds inside the close-month chain. The owner triages every flagged item, or explicitly skips it, before anything downstream runs.